The AI Fluency Index, Anthropic's February 2026 report on AI collaboration skills in Claude.ai conversations, calculated its behavioral indicators over a one-week sample covering January 20–26, 2026. The indicators held stable from day to day, and most behaviors varied by only 1–5 percentage points. Because the data came from a single week, the report noted that it could not capture seasonal or longitudinal effects.